"Most of my prompt never changes, so why is none of it reused?" asks a developer of a plant care chatbot who marked only the last, varying block. The answer lies in how Claude prompt caching performs reads. On each Messages API request, the system computes the hash of the prefix ending at the breakpoint, the block with `cache_control`, and checks for a matching cache entry. When none exists, it walks backward one block at a time and checks whether the prefix hash at each earlier position matches something already cached, for at most 20 positions.

This lookback searches for entries that prior requests wrote. It does not detect stable content behind the breakpoint and cache it. The chatbot's unchanging care guide was never a breakpoint, so no entry exists there. Setting `cache_control` on the guide's final block creates the entry that later requests read.